After the platform team reconfigured their gateway, Ravi wants proof that the change worked. He has been starting sessions and guessing from whether any warning shows up.

Claude Code has a direct indicator. In a session that's in auto mode, the permission mode where a classifier checks actions before they run, he types this at the prompt:

```text
/status
```

The **Auto mode server** row gives the answer. It reads `Enabled` while the server's checks decide the session's actions. It reads `Disabled` once the session has fallen back, meaning the server's checks no longer decide them. After a gateway fix, it is new sessions that use the server's checks again, so Ravi should run `/status` in a fresh one.